Claude Tag treats each top-level message as the start of a new task, so separate tasks should be kept in different threads. Editing a message that was already sent has no effect, and a change has to be sent as a new reply instead. Threads are not fully independent, however. Claude's channel notes, the memory saved for that channel, apply to every thread in the channel.